`sandbox_claim` is a value of the `cma-dispatcher` flag `-claim-mode` (variable `CMA_DISPATCHER_CLAIM_MODE`), which decides how a Claude Managed Agents session gets its Kubernetes Sandbox and how the pod proves its identity. In this mode the dispatcher creates a SandboxClaim, which takes a Sandbox from the warm pool. The pod authenticates with a projected service-account token, and the dispatcher verifies it with a Kubernetes TokenReview. `sandbox_claim` is the default unless the `agents.x-k8s.io` API version is `v1alpha1`; there it is refused, and `direct` is the default.